**Q: Someone in my class mentioned an "insider threat program for AI." What's the idea, and whose is it?**

Philip Martin, Uber's Chief Information Security Officer, argued for it in an Anthropic interview published October 13, 2026. His starting point was that every company already runs an insider threat program for its people. Companies accept sometimes onerous data retention, and they monitor things they would rather not monitor, because humans occasionally act outside the bounds of their role. Martin said that frontier models introduce the same risk, since they may be directed to act outside the constraints people expect them to operate within. He concluded that AI needs the equivalent capability, and that an insider threat program for models "is going to be essential to rolling these systems out safely and securely."